**Q: I downloaded the scientific-problem-selection ZIP, but there's no Add option anywhere in Claude.ai. I can't even find skills. Is the download broken?**

A missing skills area or Add option points to a setting to check in Claude. Search Settings for "Code execution" and make sure it is turned on. If your account is on a Team or Enterprise plan, contact your team admin, since Organization Owners control the skills and code execution switches in Organization settings. Once skills and Add are visible, finish adding the Scientific Problem Selection skill: open skills in Claude, select Add, choose the upload option, and pick the skill zip file you already have.